The board-minutes skill in Anthropic's corporate-legal plugin neither finalizes nor distributes minutes. What it produces is a draft, and that draft requires attorney review before circulation. The attorney reviews the output, edits it and circulates it through their own process. Both limits are listed under the skill's heading "What this skill does not do".